**Surviving a refused custom tool result during a workflow run**

A client following dynamic workflow runs in Claude Managed Agents (beta) replies right away to each custom tool call whose `evaluated_permission` is `allow`. The reply can still be rejected, for example when it arrives after the server archived the thread that made the call. Such a rejection should be recorded without stopping the loop. It is an HTTP 400, which the Python SDK raises as `anthropic.BadRequestError`:

```python
def answer(client, session_id, event, text):
    try:
        client.beta.sessions.events.send(session_id, events=[{
            "type": "user.custom_tool_result",
            "custom_tool_use_id": event.id,
            "content": [{"type": "text", "text": text}],
        }])
    except anthropic.BadRequestError as error:
        print(error.message)
```